The head of a lab that collects data from wearable devices is planning next quarter's work. She knows a proper analysis of this kind of data can tie up skilled people for weeks, and she wants a concrete example of how much an AI agent might shorten it.

Anthropic's customer case study on Biomni gives one. Biomni is a biomedical AI agent built by Stanford researchers and powered by Claude. According to the case study, it completed a wearable bioinformatics analysis in 35 minutes, against 3 weeks for human experts, and the case study describes that result as 800x faster. The figure belongs to that wearable analysis. For bioinformatics analysis more broadly, the case study cites a 100x speedup, so her plan should keep the two numbers apart.